**"Using a calculator tool with Claude" (Claude Cookbook)**

"Using a calculator tool with Claude" is a Claude Cookbook recipe published on April 3, 2024. It shows, in Python with the Claude API, how to give Claude a custom calculator tool. A tool here is a function in the developer's application that Claude can ask to have called. When a user poses an arithmetic question, Claude requests the calculator with a mathematical expression, the application's own code computes the value, and that value goes back to Claude, which uses it to write the answer.